When a codebase is too large to scan in full, something has to decide how to partition it, which targets come first and what to leave out. When a broad scan is finished, something has to adjust severity to fit the actual system and environment. One document does both jobs, acting as scope during discovery and as a filter during triage: the threat model, the first step of the find-and-fix loop that Anthropic laid out in its May 2026 guide "Using LLMs to secure source code".